Before adding anything to Claude, a freelance bookkeeper likes to know what she is installing. She has found a plugin for looking at her blood test results and asks two questions: what parts come with it, and what address does it connect to?

The marketplace listing for the Bloodwork plugin answers both under "What's included". There are three parts. One is a Bloodwork connector, which connects to `mcp.bloodwork.md`. The other two are skills, each with a description of when it should be used, and they are named `bloodwork-own-results` and `bloodwork-reference`.

The names show how the work is divided. `bloodwork-own-results` reads the person's own blood test results in Bloodwork, while `bloodwork-reference` looks up blood tests in the Bloodwork reference. Having checked the address and the two skill names, the bookkeeper can choose "Add to Claude" on the listing.